**How to break down a repeated workflow with Claude**

This procedure follows an exercise in the Claude Academy course AI Fluency for Scientists (beta). You split one of your workflows into steps yourself, Claude splits the same workflow, and you compare the results. A step here is a unit of work with inputs, a process and outputs. It does one thing, it can be checked on its own, and its output is exactly the input that a later step needs.

1. Pick a workflow that you repeat, and list its steps on your own, before involving Claude.
2. Go to your course chat with Claude and send this prompt, replacing the bracketed text with your workflow:

```text
Here is a workflow I repeat: [your workflow]

Ask me up to five questions about how I do it. Then break it down into steps. Be extremely specific and granular in your steps. Answer in a table: the step, its inputs, its process, its outputs, and how I would check that the step went right.
```

3. Answer the questions that Claude asks.
4. Compare Claude's list of steps with the one you wrote. The aim of doing the breakdown a second time, with Claude's help, is to see whether it lands somewhere different.
5. When the table is right, save it by writing this in the same chat:

```text
Save the table in my folder as a file called "workflow steps."
```